The first interactive visual that streams into a Claude.ai conversation may not be quite right. It might need another variable, it might be more complex than the learner wants, or it might lack a toggle for a concept that was left out. The fix is to state the missing piece in the chat. Claude takes that feedback and redraws the visual, and the user can keep refining it through further messages.